**Gap review: from the example VNC driver to a production one**

The files `vnc_computer.py` and `vnc-computer.ts` in the Computer Toolset Quickstart (anthropics/claude-quickstarts) hold a driver of a few hundred lines, the component that runs Claude's desktop tool calls. It extends the Anthropic SDK's abstract computer toolset, covers ten of the toolset's tools, and handles one desktop over raw RFB, the VNC protocol. Its README describes it as a demonstration of the interface and says it is not production code. The table records several things it lacks.

| Area | Behaviour of the example driver |
| --- | --- |
| Screen size | Sends the screen as it is and, on connecting, refuses one over 1920 wide or over 1200 tall |
| Resizing | Does not handle a screen whose size changes mid-connection |
| Authentication | Has no VNC password support and needs the `None` security type |
| Protocol version | Speaks RFB 3.7 or newer only |
| Encoding | Uses Raw only |
| `wait` | Has no upper bound on the duration |
| Unresponsive server | Fails a screenshot after 10 seconds, then every later one |

Three rows have consequences beyond the missing feature. Supporting a larger screen may involve scaling in both directions: the image to fit the model's image limits, and the coordinates back again. Raw encoding means the entire screen travels uncompressed with each screenshot, about 4 MB at 1280×800, which suits localhost and is slow anywhere else. After the server stops answering, the way back is to build a new driver.

The README states that a production driver needs most of what the example leaves out, and that the SDK's computer toolset guide covers each part.